**Data design: what an authorization server stores to accept agent grants**

Verifying workload authorization grants from Claude Managed Agents (beta, by request) depends on records that your OAuth authorization server keeps. A grant is a short-lived JWT that Anthropic signs to identify an agent and its organization.

| Record | Why it's needed |
| --- | --- |
| Customer issuer URL | `iss` must match a stored value exactly |
| Expected `tenant` | Optional second test of who the customer is |
| Account identifiers | Resolves `aud_tenant`, if you use it |
| Allowed and default scopes | Decides what the caller may receive |
| Accepted `jti` values | Detects replays |

**Customer issuer.** This Anthropic URL identifies the organization that runs the agents. Collect it once per customer over a channel that lets you confirm their identity, check that it begins with `https://identity.anthropic.com/issuers/`, and save the whole URL against the customer's account or accounts.

**Tenant.** Each Claude Managed Agents customer has an issuer URL of its own. Certain other issuers are shared among many customers and separate them by `tenant`, which is the reason to consider requiring that claim to match as well.

**Accounts.** Where one customer can hold several accounts, assign identifiers such as `acme-prod`. Reject a grant that omits `aud_tenant`, verify that the named account is owned by the customer in `iss`, and issue the token for that account.

**Scopes.** Tell customers which scopes to request. Keep a default scope, since the `scope` parameter might be absent and the caller must then be checked against the default.

**Replay records.** A grant passes only if its `jti` is new and the current time lies between `nbf` and `exp`. Allow a few seconds of skew if you check `iat`.